**Deprecated scope in Linked billing**

The deprecated scope matters in Linked billing, a feature of Claude Platform OAuth (a Beta Service), because of what it doesn't provide. A linked customer normally comes with a credential of their own: an OAuth access token that can bill only that customer. When the deprecated scope is the only one the customer approved, that token doesn't exist. Setups built on per-customer tokens, such as an agent sandbox that reads one customer's access token from a credentials file, have no token to use for that customer.